The WordPress plugin for Claude lists twelve tools whose names begin with `wpcom-content-`. Content items and terms each have create, delete, get, list and update tools, while content types have get and list.

```
wpcom-content-items-create
wpcom-content-items-delete
wpcom-content-items-get
wpcom-content-items-list
wpcom-content-items-update
wpcom-content-terms-create
wpcom-content-terms-delete
wpcom-content-terms-get
wpcom-content-terms-list
wpcom-content-terms-update
wpcom-content-types-get
wpcom-content-types-list
```

All of these names appear under Tools on the plugin's Claude marketplace page.